**Exercise with answers: choosing a resume limit**

*Scenario.* A Python job generates long tutorials with `claude-opus-5-6` and relies on Resumable Messages, the beta feature in which a paused Claude turn continues in a later request through a resumption token.

```python
from anthropic import Anthropic, BetaAutoResumeMiddleware

client = Anthropic(middleware=[BetaAutoResumeMiddleware(max_resumes=3)])

with client.beta.messages.stream(
    model="claude-opus-5-6",
    max_tokens=32768,
    messages=[{"role": "user", "content": "Write a 20,000-word guide to SQL indexes."}],
) as stream:
    response = stream.get_final_message()
```

**1. Why might one resume be too few?** A resuming request can itself pause. When the output is large relative to `max_tokens` or the server timeout, the turn can take several.

**2. The turn pauses three times and then finishes. What is billed?** Four requests: the first and three resuming ones. The SDK hands back one response, but the API bills each request.

**3. What if it would need a fourth resume?** The limit is reached, and `response` can be unfinished. The same is true when the turn gets no token, so the job must check the last response.

**4. Is the call missing `resumption` and `betas`?** No. With the middleware in place, the SDK enables the feature and sends the beta header for requests through `client.beta.messages`.

**5. Teams in other languages want the same behavior. What do they pass at client creation?** TypeScript uses `betaAutoResumeMiddleware()`, Go uses `betaresumption.WithResumes()`, C# uses `BetaAutoResumeHandler`, Java uses `BetaAutoResumeInterceptor`, and Rust uses `beta_max_resumes()`. In each case the limit counts the resuming requests of one turn.